OAuth errors 4709, 4733 and 4735, along with "redirect uri mismatch", are failures that the Zoom plugin for Claude ties to one skill through trigger phrases. The same set of triggers holds broader terms too: "zoom oauth", "zoom authentication", "server to server oauth" and its short form "s2s oauth", "zoom access token", "zoom refresh token", "authorization code flow", "device authorization" and "pkce". All of them belong to `zoom-oauth`, the authentication reference skill in anthropics/knowledge-work-plugins.